**Q: Checking my read of Claude for Manufacturing's `data-consolidate` skill: restoring leading zeros is handled more cautiously than trimming spaces. Correct?**

Correct. On the skill's five-rung normalization ladder, rungs 1, 2 and 3 (whitespace, case and punctuation) are safe to propose as automatic. Rungs 4 and 5 (restoring lost leading zeros and stripping a revision suffix) change meaning, so each always carries its own proposal. An assumed zero or a stripped revision can be wrong.

Rung 4 also has a condition of its own: `451` matches `00451` only if a zero-padded variant exists on the other side of the join. The skill tells Claude to test for that variant and not to pad blindly.